**Design note: three writes behind `record_decision`**

In the Claude Cookbook's Python fraud review agent, which pairs Claude Managed Agents with MongoDB Atlas, one cluster is both the retrieval engine and the system of record. The `record_decision` custom tool is how a verdict is persisted.

*Input.* Three fields are mandatory: `transaction_id`, `reasoning`, and `decision`, an enum limited to `approve` and `reject`. Four are optional: `confidence`, `risk_factors` (an array of strings), `escalated` and `recommended_decision`.

*Write 1, the decision.* The host-side handler inserts a decision document into the `transaction_decisions` collection.

*Write 2, the audit event.* An entry goes into `audit_events`, and its type depends on `escalated`. An ordinary case logs `decision_stored`. A case decided by a person logs `escalated_to_human` at severity `warning`, with both verdicts preserved:

```python
event_data={"human_decision": decision, "recommended_decision": recommended_decision}
```

A reader of the trail can therefore see where the reviewer overrode the agent's recommendation.

*Write 3, the lifecycle status.* The transaction itself is updated, with the verb turned into the past tense:

```python
status = {"approve": "approved", "reject": "rejected"}.get(decision, decision)
db["transactions"].update_one({"transaction_id": transaction_id}, {"$set": {"status": status}})
```

The mapping exists because the agent's precedent search filters on `DECIDED_STATUSES`, the set of status values that mark a case as decided. Writing `approved` or `rejected` matches that vocabulary and makes the case eligible as precedent in later reviews.

*Output.* The agent receives `{"recorded": True, "decision_id": ...}`, where `decision_id` comes from the stored decision document and is also passed to the audit event.